**Q: How full should an individual contributor's week be, according to the capacity-plan skill in Anthropic's Operations plugin?**

Between 75% and 80%. The capacity-plan skill, which ships in the Operations plugin of Anthropic's knowledge-work-plugins GitHub repository, sets a target utilization of 75-80% for individual contributors (ICs) and specialists. Utilization is the share of someone's working capacity that is allocated. The skill's stated reason for stopping short of a full schedule is to "Leave room for reactive work and growth." For a specialist with 40 hours of weekly capacity, that range works out to 30 to 32 allocated hours. This is the highest of the skill's role targets, since managers and on-call or support staff get lower ranges.